The Anthropic organization behind a Claude Platform on AWS account is always a new one. Signing up through the AWS Console provisions it and ties it to your AWS account. It stands apart from every organization your company already has with Anthropic, including Claude Enterprise (claude.ai) organizations procured through AWS Marketplace. In-place conversion does not exist, so a first-party Claude API organization cannot be turned into a Claude Platform on AWS organization.